Support for the `max` and `xhigh` levels of the effort parameter on Claude Platform varies by model. Claude 4.7 and later models accept both. Outside that group, only three models accept `max`: Claude Mythos Preview, Claude Opus 4.6 and Claude Sonnet 4.6. None of these three supports `xhigh`.